**Getting a review on a Claude Docs draft**

*Commentary is drafted in Claude Docs. How do I hand it to the controller for edits?*

First confirm that the figures in the draft match your budget-vs-actuals export. Once they do, click **Share** and give your reviewer, for example the controller, edit access. The reviewer then has two ways to change the commentary. One is to rewrite a line directly in the doc. The other is to leave a comment for Claude with **Send to Claude** checked, which asks Claude to make the change instead of the reviewer typing it.